Transient credential files are short-lived files that Claude Desktop on third-party (3P) writes for processes that cannot receive credentials through an in-memory channel. The process reads its credential from the file instead. Every transient credential file is created with owner-only permissions, and the app cleans these files up automatically. They sit in the app's application-data directory, under `ccd-session-secrets/<session-id>/` for sessions and `cli-probe/` for connection tests.